`ttlMs` is the time-to-live value on a task in SEP-2663, the MCP Tasks Extension proposal created 2026-04-27. When it is non-null, a client MAY use it as a backstop. If `createdAt` plus `ttlMs` has elapsed and the task's observable status has not reflected the update, the client MAY consider the task no longer usable. The value is not fixed: `ttlMs` MAY change over the lifetime of the task. SEP-2663 is Final and kept as a historical record, with the current Model Context Protocol specification as the authority.